128k max output tokens paired with a 1M token context window were the launch specifications of the Opus model that Anthropic introduced on May 28, 2026. The 1M window was the default whether a team called the model through Microsoft Foundry, Google Cloud, Amazon Bedrock, or the Claude API. That model was Claude Opus 4.8, and its model ID was `claude-opus-4-8`.